**Two tool runs in one self-hosted sandbox: does Anthropic keep them apart?**

*Our Claude Managed Agents (beta) agent runs a test suite and then a packaging step in the same sandbox, on our infrastructure. A teammate says Anthropic's multitenant isolation separates those runs. True?*

Your teammate is mixing up two layers. Multitenant isolation is one of the things Anthropic secures in the parts it runs, along with session and work queue integrity and agent-context minimization. That security boundary goes as far as the sandbox and no further. Inside it, any separation between the test run and the packaging run is entirely up to you as the host. Tools execute with whatever permissions your process has, so apply least privilege to the process user and mount only the directories the tools need.